**Smaller responses, same token count**

Hoping to cut costs, the developer of a job-listing aggregator told the API to stop returning raw pages. The responses shrank, yet the token figures in `usage` stayed where they were.

That outcome is expected. The setting in question is `"response_inclusion": "excluded"` on the Claude API's web fetch tool, in version `web_fetch_20260318` or later. It removes nested fetch calls and results that a completed code execution call in the same response already consumed. What Claude reads in that situation is the output of the code and not those blocks, so dropping them changes what the application receives and leaves token usage alone.

Two other features do address tokens. Dynamic filtering, from `web_fetch_20260209` onward with Claude 4.6 and later models and Claude Mythos Preview, filters content in code before it enters context. The `max_content_tokens` parameter truncates long text content.